Motion-triggered cameras in a nature reserve used to save single photos, and a conservation group's tool let Claude Fable 5.1 examine them as an agent with a container of raw images. The new cameras record clips. The developer wonders whether that design was only for stills and needs replacing.

It can stay. The container that Claude Fable 5.1 uses for vision work holds the raw visual input, and that input may be images or videos. When the material is footage, the raw video files go into the container. The other parts are unchanged: Claude Fable 5.1 runs as an agent with access to the container, and the container carries basic image-processing libraries such as PIL and OpenCV. The purpose is also the same, because on complex visual inputs the model does best when it can analyze, crop, and visually verify in repeated steps.